Restrictive mode is the allowlist setting that the Legal Builder Hub plugin's README advises for enterprise and law-firm deployments. It is set in `allowlist.yaml`:

```yaml
mode: restrictive
```

The README also advises populating the `registries`, `publishers`, and `connectors` lists in that file. Once the mode is on, the installer refuses to fetch, analyze, or install anything from an unlisted source. The Legal Builder Hub installs community legal skills and is part of Anthropic's claude-for-legal GitHub repository.